A physics teacher has drafted a lab handout that contains section titles, a table of measurements, two footnotes and several formulas. He wrote it in Markdown, a plain-text way of marking up formatting, and a colleague wants to revise it in Word. His question is whether those parts will still be workable after conversion.

Markdown to Word, a Claude marketplace plugin made by Pagespool, addresses this. According to its listing, the .docx file it returns has "real headings, tables, footnotes and equations that you can go on editing in Word." All four kinds of content in his handout are on that list. He pastes the Markdown, receives the .docx file, and passes it on. His colleague can then open the document in Word and change a heading, a table entry, a footnote or an equation.